**Q: Odd one in Claude Approvals. A teammate approved my pull request. I then pushed a change touching only files whose rules name other approvers, and her approval still counted. Is that a bug?**

That's expected if your policy file, `.claude/approvals.yml`, has a `reuse` key, the key that says which earlier approvals and classifier answers continue to count after a push that changes the diff. Once a policy file has that key, a person's approval can still count after a push that changes only files where that approval couldn't count.

Your push fits this case: files whose rules name only other approvers are one example of files where your teammate's approval couldn't count. Keep this behavior in mind before relying on `reuse`.